`_state.json`, stored under `.claude/hillclimb/<flow>/` in the `/claude-api build-eval` layout, accepts two settings besides `metrics`. A `perf_fields` list names the per-case fields that the runner actually measured, so the table shows those in place of zeros for default columns that were never tracked. A `prices` map covers models absent from the full viewer's built-in price table and has this shape:

```
prices: {model_id: {in, out}}
```